CREparser Lease Abstraction, a connector in the Claude marketplace, has three pairs of tools in which one name contains "validate" and the other "show":

- `lease_validate_abstract` and `lease_show_abstract`
- `loi_validate` and `loi_show`
- `consent_validate` and `consent_show`

The names match the three jobs in its listing: lease abstracts, letter of intent (LOI) checks against the signed lease, and landlord consent sweeps across a portfolio.